# Cursor-based pagination in the Model Context Protocol

The Model Context Protocol (MCP) lets a client ask a server for lists of what it offers, and some of those lists can be large. MCP therefore supports pagination, in which the server yields results in smaller chunks rather than all at once. The mechanism matters most when a client connects to an external service over the internet. It also helps local integrations, where it avoids performance issues with large data sets.

In specification version 2026-07-28, four operations support pagination:

| Operation | What it lists |
|---|---|
| `resources/list` | Available resources |
| `resources/templates/list` | Resource templates |
| `prompts/list` | Available prompts |
| `tools/list` | Available tools |

MCP does not number its pages. It uses a cursor, an opaque string token that represents a position in the result set. "Opaque" describes an obligation on the client: it MUST treat the cursor as a token whose contents are not its concern. A client makes no assumptions about the cursor's format, and it does not try to parse or modify the value. A cursor such as `eyJwYWdlIjogM30=` may look decodable, but a conforming client hands it back exactly as it arrived.

Page size follows the same division of responsibility. The server decides how many items go into each page, and clients MUST NOT assume a fixed page size. A client that received a certain number of tools on one page of `tools/list` cannot count on the next page holding the same number.